Mei's telemetry collector lives on a private `10.` address, and her cloud instances can reach a metadata service. She wants her Claude Code sign-in server to talk to the first without being tricked into calling the second.

Claude apps gateway has a server-side request forgery (SSRF) guard for this. It covers the gateway's requests to your identity provider (IdP), your OTLP collectors, and `provider: anthropic` upstreams. The guard resolves DNS, blocks link-local and cloud-metadata addresses (plus loopback and `0.0.0.0` by default), and pins the connection to the resolved IP. Those requests then can't be redirected to cloud metadata endpoints.

Mei's collector is allowed, since the guard permits RFC 1918 private ranges, where IdPs and collectors commonly live. The check works differently for other upstream providers, for traffic carried by a forward proxy, and when `CLAUDE_GATEWAY_ALLOW_LOOPBACK=1` is set.